Four questions about trace export are answered in one place when the Claude API returns a telemetry destination, its record of an OpenTelemetry collector. Are traces being received? See `enabled`. What do the spans include? See `content_mode`, with a value such as `"metadata_only"`. Is there a dedicated URL for traces? See `endpoint_url`. How many bytes of prompts, responses and tool inputs or outputs can one span carry? See `max_content_bytes`, which applies once `content_mode` is `content`. All four sit inside the response's `traces` object.